Checking that disposals in TRES Finance follow a FIFO or LIFO cost basis method means seeing which acquisition lot each disposal used up, and the Cost Breakdown report (`COST_BREAKDOWN_RAW_TRANSACTIONS`) shows that. Finding candidates for tax-loss harvesting means finding underwater lots, those with a negative value in the Unrealized Gain ($) column, and the report to filter is Cost Basis Stack Per Wallet (`COST_BASIS_STACK_PER_ACCOUNT`). Both choices are recommendations of tres-report-advisor, a skill in the TRES Finance plugin for Claude Code.